# Worked example: keeping a local list of Claude Managed Agents memory stores

Suppose an internal tool shows which memory stores exist in a workspace, using Claude Managed Agents webhooks (beta, header `managed-agents-2026-04-01`). Its endpoint subscribes to all three memory store event types:

- `memory_store.created` fires for stores you create and also for stores that an Anthropic-operated process clones from one of yours, so an unfamiliar ID can appear.
- `memory_store.archived` fires on archival. Archiving an already-archived store again produces nothing.
- `memory_store.deleted` fires on deletion, including when the store was archived beforehand.

Changes to individual memories or memory versions send no webhook events at all.

In this Python sketch, `event` is a verified webhook event, and `drop_store` and `refresh_store` are the tool's own functions. `refresh_store` fetches the store through the API and saves its current state.

```python
seen_events = set()
deleted_stores = set()


def handle(event):
    if event.id in seen_events:
        return  # retry of an event already processed

    if event.data.type == "memory_store.deleted":
        deleted_stores.add(event.data.id)
        drop_store(event.data.id)
    elif event.data.id not in deleted_stores:
        refresh_store(event.data.id)

    seen_events.add(event.id)
```

The first check exists because one event can be delivered more than once. `event.id` matches the `webhook-id` header and identifies the event, not the attempt.

The deletion branch makes no fetch, since no object remains and the event is final. Deleting a store also removes its memories and memory versions without per-memory events, so `drop_store` clears the tool's records of those on this one signal.

The `deleted_stores` set handles ordering. Delivery order isn't guaranteed, and `memory_store.deleted` can arrive before `memory_store.archived` for the same store. For stores that still exist, the saved state comes from the fetched resource and not from the sequence of events.